# How a platform establishes eligibility for Enterprise Frontier Safeguards

A platform is an organization that serves Claude to its own end customers. Only some of those customers can receive Enterprise Frontier Safeguards (EFS) through the platform. The EFS customer eligibility rules govern two things: how the platform establishes eligibility while onboarding a customer, and how it serves the customers who end up without EFS.

**Written criteria come first.** A platform whose eligibility criteria Anthropic has approved in writing applies those criteria before anything else. It keeps a record of the criteria, the date, and the result. When the customer passes and also has a direct agreement with the platform, the platform can mark the customer as eligible without consulting Anthropic's eligibility list. When the customer doesn't pass, the platform checks the eligibility list as well.

**The mark replaces Anthropic's verification.** For a customer that the platform marked, Anthropic accepts the mark instead of running its own verification. On Claude Platform, this means that the platform neither creates nor sends that customer a verification link for EFS. The Claude Console might display a Verification Portal link (portal.anthropic.com) when someone adds or marks a user profile, and the platform has no need of it for a marked customer.

**Direct application is a separate path.** Anthropic may tell a platform that its customers apply directly to Anthropic. Such a platform receives no eligibility list and marks no customers. More responsibility sits with the customer on this path: each one must hold their own bucket and key, and each one reviews their own Safety Cases.